**New CA certificate is uploaded to our MCP tunnel and the proxy is redeployed. Safe to hit Revoke on the old one now?**

One check remains: confirm that traffic is flowing. For an MCP tunnel on Claude Platform (research preview), a rotation without downtime follows this sequence:

1. Register the new CA certificate while the old one is still active. A tunnel allows two active certificates.
2. Redeploy your proxy with the new key pair.
3. Confirm that traffic flows.
4. Click **Revoke** on the old certificate's row in the Claude Console.

You have finished the first two steps. After the fourth, don't expect the row to disappear from the **Certificates** section of the tunnel's detail page. The old certificate remains listed and carries a **Revoked** badge.